**"Allow attributed view for people you share with"**

"Allow attributed view for people you share with" is an optional toggle in Claude smart reports, the usage analyses offered on Claude Enterprise plans. It comes up both when creating a report and when sharing one. The toggle is available only while the organization-level setting "Allow attribution to individual users" is on. That setting, which controls whether viewers can ever see who ran a session, is off by default, and an Owner or Primary Owner turns it on in Organization settings > Capabilities.